**From query text to one merged, sorted result list**

Answering a query across several indexes takes four steps in the multi-index RAG (retrieval-augmented generation) pipeline of Building with the Claude API, a Claude Academy course. Results are collected from every index, each document's rank is tracked across those indexes, reciprocal rank fusion (RRF) scoring is applied to the ranks, and the merged list comes back sorted. All four steps belong to one Python method on the `Retriever` class, whose signature is:

```python
search(self, query_text: str, k: int = 1, k_rrf: int = 60)
```